**I embedded all my articles with Voyage AI. Now I just compare the user's question text against those vectors, don't I?**

The question has to become a vector first. An embedding is a numerical representation of text, and semantic search happens in the vector space where embeddings live. You convert the documents, convert the query, and then run a nearest neighbor search that picks the most relevant document by distance in that space.

The quickstart in Claude Platform's embeddings guide uses one model, `voyage-4`, for both sides. In Python:

```python
import voyageai

vo = voyageai.Client()
doc_embds = vo.embed(documents, model="voyage-4", input_type="document").embeddings
query_embd = vo.embed([query], model="voyage-4", input_type="query").embeddings[0]
```

Here `documents` is your list of article strings and `query` is the question. The nearest neighbor search then compares `query_embd` with each vector in `doc_embds`.